**From a local Express server to an https address**

To give a local Express server an https address for a Zoom App, a developer can open a tunnel with ngrok before launching the server. Dependencies come first, through `npm install`. The tunnel follows, then its https URL is copied and written into `.env`, and the server starts last. This five-step order comes from the Hello World Zoom App quick start in the zoom-apps-sdk skill of the Zoom plugin, part of the anthropics/knowledge-work-plugins repository.

```bash
npm install
ngrok http 3000
# copy the https URL, then update .env with it
npm run dev
```